An audit of a Claude Tag Bundle should catch credentials added by hand in claude.ai as well as those created by code. One call in the Claude Tag API (beta, Claude Enterprise only) covers both, and it also serves to look up a credential's ID. The newest credential comes first. Although the response is paginated, a Python `for` loop pulls further pages as needed. That call is `credentials.list`:

```python
client = anthropic.Anthropic()

for credential in client.beta.organization.claude_tag.bundles.credentials.list(
    "capp_011CZkZjLP1cWxj5EtMmdgbq"
):
    print(credential.id, credential.display_name)
```